**Checking what a ReAct agent is told about its tools**

A developer who wants to read the instructions behind a LlamaIndex ReAct agent's tool choices can print them. In the Claude Cookbook's March 2024 Python notebook, the printout shows a system prompt labeled `agent_worker:system_prompt`. It has a `{tool_desc}` placeholder where the available tools are listed and a `{tool_names}` placeholder in the line describing the Action. The text is each prompt's `.template` attribute, and the prompts come from `get_prompts()` on an `agent` built with `ReActAgent.from_tools`.

```python
prompt_dict = agent.get_prompts()
for k, v in prompt_dict.items():
    print(f"Prompt: {k}\n\nValue: {v.template}")
```